A data-migration assistant marks every HTTP 200 from the Claude API as a finished job. Customers report that the longest migration scripts end abruptly, yet the error dashboard is empty.

The assistant has Resumable Messages enabled (beta, header `resumption-2026-10-08`), and that feature reports the server timeout, the time that the API works on one request, as a normal stop. The response is a 200 with:

```json
"stop_reason": "server_timeout"
```

This stop sometimes arrives earlier than the configured value, so elapsed time is an unreliable test. The code should read `stop_reason`. When the response has a resumption token, the assistant resumes it exactly as it resumes a `max_tokens` stop. A handler for `timeout_error` is still needed, because a request ends in that error when it has no new output or when the API can't stop it cleanly, and only then.